**Is withdrawing a tool final?**

No. In a Claude Messages API conversation using the `inline-tools-2026-09-15` beta header, a withdrawn tool can come back in a later system message, either re-offered or defined again through `tool_addition`. Withdrawing it never involves resending the schema. Although additions can carry a whole definition, the withdrawing block names the tool with a reference such as `{"type": "tool_reference", "name": "get_weather"}` in its `tool` field. That block's type is `tool_removal`.